**Q: What's `anthropic-skills` in plugin analytics? Did my team install it?**

Usually not. When `GET /v1/organizations/analytics/plugins`, the Claude API's Get Plugin Usage endpoint, returns a row whose `plugin_name` is `anthropic-skills`, that row generally doesn't represent a plugin that members installed. It collects use of skills that the Claude desktop app adds to some of the Cowork and Claude Code sessions it runs. Anthropic's built-in skills are one example, and skills enabled on a member's account are another.

Skills used in chat or in cloud sessions almost never add to this row, so it isn't a total of skill use. The `/skills` analytics endpoint is the one for tracking skill use.